**Q: Does one beta header cover both `/v1/sessions` and `/v1/tunnels`? And do I send it only on the first call?**

No on both counts. These Claude API endpoints are betas scoped to their own header values, and the value is required on every request:

| Endpoints | `anthropic-beta` value |
| --- | --- |
| `/v1/agents`, `/v1/sessions`, `/v1/environments` (Claude Managed Agents) | `managed-agents-2026-04-01` |
| `/v1/tunnels` (MCP tunnels) | `mcp-tunnels-2026-06-22` |

A request to `/v1/sessions` therefore includes:

```http
anthropic-beta: managed-agents-2026-04-01
```

Only raw HTTP callers add these values themselves. If you use a Claude client SDK, its `client.beta` namespace (`client.Beta` in C# and Go, `client.beta()` in Java and Rust, `$client->beta` in PHP) attaches the right header automatically.